**Can another company that sends the same prompt hit my Claude prompt cache?**

*We use a popular open-source system prompt with the Claude API. Lots of other teams must send exactly the same text. Do we all share one cached copy, so my first request might already be a cache read?*

No. Prompt caching, which lets the Claude API resume from a previously processed prompt prefix, is isolated by organization. Two different organizations never share caches, even when the prompts they send are identical. A prefix that another company cached gives you no cache hit, and a prefix that you cached gives them none. Any read that you see in `cache_read_input_tokens` comes from an entry written within your own organization.